**Q: Some remote sessions from the Claude Compliance API have a user ID but a null email. Is my data corrupted, and how do I tell who owns a session?**

The data is fine. In the Compliance API for Claude Enterprise organizations, each remote session, such as a cloud Cowork session, is owned by either a user or an agent, never both. On a user-owned session, the `user` object holds the owner's `id` and `email_address`, while `agent_id` and `started_by_user` are both `null`:

```json
"user": {
  "id": "user_01WxYzAbCdEfGhJkMnPqRsTu",
  "email_address": "user@example.com"
},
"agent_id": null,
"started_by_user": null
```

`email_address` is `null` when that user is no longer a member of an organization your key can read.